**Which tools should show up if my Zoom MCP connection is working?**

That depends on which of the Zoom plugin's connectors you are checking. For the main Zoom MCP connector, the OAuth setup guide of this partner-built Claude plugin says to confirm that your client can see four tools: `recordings_list`, `search_meetings`, `get_meeting_assets` and `get_recording_resource`. The dedicated Zoom Docs server has its own pair to look for, `create_file_with_content` and `get_file_content`. In the guide's verification list, these checks come after you export the token variables and restart Claude Code or re-enable the plugin, which restarts the bundled MCP server with the token.